The per-model figures for the Claude API's tool use system prompt, the prompt added automatically to enable tools, come with an assumption and an exclusion. They assume that the request provides one tool or more. They leave out the tokens of the `tools` parameter, of `tool_use` blocks (Claude's calls) and of `tool_result` blocks (the outputs sent back), which are counted separately. One case falls outside the figures: when no `tools` are provided, a tool choice of `none` adds 0 system prompt tokens.